**Q: I figured Zoom Contact Center variable logs would be nested under `/contact_center/variables`, with the usual create and update calls. Is that how it works?**

No on both counts. Variable logs in the Zoom Contact Center API have a path separate from variables, `/contact_center/variable_logs`. The endpoint inventory in the Zoom plugin of Anthropic's knowledge-work-plugins repository lists three operations for them:

```
GET    /contact_center/variable_logs                  (listVariableLogs)
GET    /contact_center/variable_logs/{variableLogId}  (getVariableLog)
DELETE /contact_center/variable_logs/{variableLogId}  (deleteVariableLog)
```

You can list the logs, read one or delete one, using the operation IDs in parentheses. The inventory lists no create or update operation for variable logs.